**Tracing an upload that stops before it reaches storage**

How far the requests got tells you what to inspect when a file from Claude never lands in your storage. A first call that reached your MCP server leaves three suspects: the target URL's host, the rules for an `include` target if you use one, and whether your response matches the upload request format. Total silence at the server points earlier, either to an address that doesn't exactly match one on your directory listing or to a tool schema that doesn't match the file argument. Both cases concern Claude's experimental connector file transfers.